Because a flat settlement assumption makes PayPal inflow timing overconfident, the lag should come from the account's own records. The method is to take actual `transaction_date` → `completed_date` pairs from the PayPal transaction history, compute the lag from them, and apply the resulting mean and standard deviation per customer or transaction type. Claude receives this instruction from the cash-flow-snapshot skill in Anthropic's Small Business plugin.